Finding bugs, security issues, performance problems and maintainability concerns in code is the job of the `code-review` skill. Handling a production incident, from triage through status updates, runbooks and postmortems, falls to `incident-response`. Architecture diagrams, API design and data modeling for systems and services come under `system-design`. Claude draws on these skills automatically when they are relevant, and all three are part of the engineering plugin in Anthropic's `anthropics/knowledge-work-plugins` repository.